A media buyer registers several competitors by pasting links to their Facebook pages. Most go through, one fails, and he wonders whether he mistyped the link.

The link may be correct. When `quickdesign spy add` receives a Facebook page URL such as `https://facebook.com/<slug>`, QuickDesign's backend service, the BFF, has to turn the slug, the handle at the end of the URL, into a numeric page ID. It does this by running a Playwright probe against the Meta Ad Library.

According to the QuickDesign skill, that probe fails for about 10-20% of slugs. The skill's examples of causes are a renamed page, a geo-restricted page, and a brand that uses a non-obvious URL handle. Passing the numeric page ID instead bypasses the probe entirely, which is why the skill ranks the numeric ID above the page URL when adding a brand to Spy Brands, QuickDesign's competitor ad library.